**Worked example: three tasks, two Claude Code sessions, one verifier**

Priya's plan from plan mode lists three tasks: an authentication feature, a rate-limit fix, and a login cleanup. The rate-limit fix touches files that the others leave alone. The cleanup edits the same files as the authentication feature, so those two go into one session, in sequence.

That leaves two streams. Each gets a worktree, a separate checkout on its own branch that keeps sessions from colliding on files. She runs one command per terminal:

```
claude --worktree feature-auth
claude --worktree fix-rate-limit
```

Both streams need the same check before they finish, so she turns it into a subagent, a helper that works inside a session. Its definition is a Markdown file giving a name, a description of when to use it, and the permitted tools. She saves it as `.claude/agents/verifier.md` and checks it into Git so her team shares it:

```markdown
---
name: verifier
description: Runs the app and checks the change works before the session reports done
tools: Bash, Read
---
Start the app with make run. Exercise the changed behavior and the two
nearest neighboring flows. Report what you ran, what you saw, and any
behavior that does not match plan.md. Do not fix anything; report only.
```

The verifier launches the app, tries the change plus the two closest flows, and reports mismatches with plan.md without repairing them.

To judge the setup, Priya watches two leading indicators: her concurrent sessions while review quality holds, taken from the OpenTelemetry export, and how much of her day is steering rather than waiting. Her lagging indicator is changes merged per week, read beside the rework rate in the PR history.